An e-learning course builder shows instructors a meter of how much source material they can upload, and the developer is writing a separate limit rule for each 5-series Claude model the product might support.

A single rule covers them. All 13 current 5-series models are Active with a 1M-token context window and 128K max output:

- Fable: `claude-fable-5-2`, `claude-fable-5-1`, `claude-fable-5`
- Mythos: `claude-mythos-5-2`, `claude-mythos-5-1`, `claude-mythos-5`
- Opus: `claude-opus-5-6`, `claude-opus-5-5`, `claude-opus-5`
- Sonnet: `claude-sonnet-5-6`, `claude-sonnet-5-5`, `claude-sonnet-5`
- Haiku: `claude-haiku-5-5`

What does vary is access: the three Mythos models are limited to verified organizations, so an unverified course builder offers the other ten. For live figures at runtime, the meter can read `max_input_tokens` and `max_tokens` from the Models API, through `client.models.retrieve` in the Python SDK.